**How to install, inspect and check a Claude Code plugin (2.1.139 to 2.1.142)**

Plugins add components such as commands and skills to Claude Code, Anthropic's agentic coding tool. These steps use features added between versions 2.1.139 and 2.1.142.

1. **Pick the clone protocol.** On a machine without a GitHub SSH key, use the `CLAUDE_CODE_PLUGIN_PREFER_HTTPS` environment variable, added in 2.1.141. It clones GitHub plugin sources over HTTPS instead of SSH.

2. **Install from a marketplace.**

   ```bash
   claude plugin install <name>@<marketplace>
   ```

   Since 2.1.139, the command refreshes the marketplace automatically and retries before it reports a plugin as not found.

3. **Review contents and cost.**

   ```bash
   claude plugin details <name>
   ```

   Introduced in 2.1.139, this shows the plugin's component inventory and its projected token cost per session.

4. **Look for ignored folders.** A default component folder such as `commands/` is silently ignored when `plugin.json` sets the matching key. Version 2.1.140 added a warning for this case, which appears in `/doctor`, `claude plugin list` and `/plugin`.

5. **Check for a root-level skill.** As of 2.1.142, a plugin that has a `SKILL.md` at its root and no `skills/` subdirectory is surfaced as a skill. Both conditions apply.

6. **Refer to the project directory.** Since 2.1.139, plugin configs can write `${CLAUDE_PROJECT_DIR}` in commands, and MCP stdio servers receive `CLAUDE_PROJECT_DIR` in their environment just as hooks do.